`ZoomVideoSDKBot`, the Linux bot in the session-join example of the partner-built Zoom plugin in Anthropic's knowledge-work-plugins repository, takes three required command-line arguments and one optional one. The session name, user name and JWT token come first, and a session password may follow as the fourth. Its usage message marks the password with square brackets: `<session_name> <user_name> <jwt_token> [session_password]`. The example's test with a password looks like this:

```bash
./ZoomVideoSDKBot "test-session" "Bot" "$JWT_TOKEN" "password123"
```